**The outputs of the bump-plugin-shas action**

The `bump-plugin-shas` action is a GitHub composite action in the `anthropics/claude-plugins-community` repository. It refreshes the pinned commit SHAs of external entries in a plugin marketplace file (`.claude-plugin/marketplace.json` by default), validates each stale plugin at its new commit, and gathers the passing updates into a single pull request. A run reports its results through three outputs: `bumped`, `skipped` and `pr-url`.

Two of these are JSON arrays, and their elements have different shapes. The `bumped` array holds objects of the form `{name, old_sha, new_sha}`, so each element records a plugin's name together with the commit it was pinned to before and the commit it moved to. The `skipped` array holds objects of the form `{name, reason}`, pairing a plugin's name with an explanation in place of any SHA values. One case that lands in `skipped` is an entry flagged `releases-only` in the `tracking-config` file whose repository has no published GitHub release (HTTP 404): its pin is held quietly and the hold is recorded there.

The third output, `pr-url`, is a URL rather than an array. It points to the bump pull request that the action opens or updates from `pr-branch`, whose default is `bump/plugin-shas`. When there is nothing to bump, `pr-url` is empty.

| Output | Content |
|---|---|
| `bumped` | JSON array of `{name, old_sha, new_sha}` |
| `skipped` | JSON array of `{name, reason}` |
| `pr-url` | URL of the bump PR, empty if nothing to bump |